**CircleCI connector: deployment tools**

The CircleCI connector on the Claude marketplace, which connects Claude to a user's CI/CD pipelines, lists seven tools related to deployment:

```
get_deploy_component
get_deploy_environment
list_deploy_components
list_deploy_component_versions
list_deploy_environments
list_deployments
rollback_deploy_component
```

Two start with `get_`, four start with `list_`, and one starts with `rollback_`. The listing counts managing releases and rollbacks among the things Claude can do with the connector.